Nadia supports a security sensor whose installer fails in Claude's virtual machine (VM) on some analysts' laptops. She has been asking them for screenshots, hoping to learn what number the installer returned.

Claude Desktop sends that detail to the organization's OpenTelemetry collector in its failed EDR (endpoint detection and response) install event, `lam_vm_edr_extension_install_failed`. An `edr_outcome_kind` of `script_failed` means the install script ran and failed, or the VM couldn't start it or lost track of it. Common values of `edr_outcome_reason` are `script_exit_nonzero`, `script_timeout`, `script_signaled`, `script_not_started` and `script_outcome_unknown`.

The `exit_code` attribute gives the script's exit code for two of those reasons, `script_exit_nonzero` and `script_not_started`. Nadia groups the records by reason, then reads `exit_code` on those two groups.